Refusals used to be handled quietly in a pest control company's field assistant, because another model picked up the request. After the developer let slow treatment-plan jobs run in the background, some refusals started reaching technicians with no error in the logs.

The assistant sends `fallbacks: "default"`, the server-side fallback setting on the Claude Messages API, and it now uses async tools. When a request has the wait tool, a running result (`status: "running"` on a `tool_result`) or a late result (a further result for the same call), the API skips fallback models that don't support async tools. If no fallback model is left for the refusal's category, the refusal stands.

The app therefore needs its own handling for refusals. Listing models in `fallbacks` is stricter: an unsupported model there returns a 400 error. A client-side fallback model must also support async tools.